`capabilities.server_tools.web_search.supported` answers one question about a Claude model: does it accept the web search tool? The value comes from the Models API, so it can be read before any request with web search is sent. A developer considering `claude-haiku-5-5` for a news summarizer, for example, can read this field for that model first and then add the `web_search` tool to the Messages API request.